**Our Claude API traffic is mostly a lunchtime rush with a quiet night. A colleague compared mean spacing between calls to the cache TTL and declared caching either "works" or "doesn't." Is that test sound?**

It isn't, because an average gap ignores burstiness, and your traffic is bursty. Requests packed into the rush can arrive well inside the TTL (the prompt-cache entry's lifetime) while overnight ones miss, and a single mean hides both. Two estimates beat it. With timestamps, sort them and count a hit whenever the gap to the previous request is <= TTL, since reads refresh the entry. With only aggregate volume, use the Poisson approximation `1 - e^(-lambda·TTL)`, where lambda is requests per second.